Which documents can Claude reach when someone at an investment firm searches the team's archives? For connectors that each person signs in to individually, the limit is that person's own access, because the connector works under the permissions the person already has. A document outside those permissions is out of Claude's reach through that connector. Anthropic explains this in its guide "The AI investment firm."